# A pairing conversation about the `workflows` setting in Claude Managed Agents

Two engineers are configuring agents with the Python SDK for Claude Managed Agents (beta).

**Priya:** This agent repeats one cleanup step over several hundred product listings. Which feature suits that?

**Tomas:** Dynamic workflows. They fit jobs with many pieces, such as hundreds of documents to review, many sources to cross-check, or one step repeated across many items. They are also the recommended setting whenever an agent uses other agents. The agent writes a program that runs many agents in phases, and the server executes it as a run.

**Priya:** Is that the `Workflow` tool I use in Claude Code?

**Tomas:** No. Claude Code has its own dynamic workflows under that tool. This one lives in the agent's `multiagent` field:

```python
multiagent={"type": "multiagent_20261001", "workflows": {"type": "enabled"}}
```

Add a line to the `system` prompt saying when to start a run. Each agent in a run spends tokens, so create the session with a budget. The amount is in cents, so this one is $25:

```python
budget={"type": "limit", "max_list_cost": {"amount": "2500", "currency": "USD"}}
```

**Priya:** The second agent has a small roster, and its owner said to keep it cheap. I'll drop the `workflows` key.

**Tomas:** Dropping it leaves workflows on. Enabled is the default for `multiagent_20261001`, so the off state has to be written:

```python
"workflows": {"type": "disabled"}
```

**Priya:** And if the owner had never mentioned cost or workflows?

**Tomas:** Then a team of agents gets them turned on. Describing the job in general terms is not a request to leave them off. This type is unavailable on Amazon Bedrock, which accepts only the older `coordinator` type.